For an `mcp_toolset` entry in Claude Managed Agents (beta), `default_config.permission_policy` is the rule for which calls to that MCP server's tools can run. Its reach includes the tools that the server has now and any that it adds later. This Python entry sets `always_ask`, so both groups wait for approval:

```python
{
    "type": "mcp_toolset",
    "mcp_server_name": "github",
    "default_config": {
        "permission_policy": {"type": "always_ask"},
    },
}
```

Set `always_allow`, which skips checks, only for an MCP server that you trust.